The code-review skill of the Engineering plugin in Anthropic's knowledge-work-plugins repository gives instructions for two connectors besides source control. If a project tracker (placeholder `~~project tracker`) is connected, it links findings to related tickets and verifies that the pull request addresses the stated requirements. If a knowledge base (placeholder `~~knowledge base`) is connected, it checks the changes against team coding standards and style guides.